**How to let Claude Code cloud sessions run commands on your computer**

With local tools turned on, a Claude Code cloud session can run commands on your computer and work with the files there. The setup takes place in the Claude desktop app, and the order of the two settings matters.

1. **Check your plan and operating system.** Local tool calls, meaning the file work and commands that a cloud session carries out on your machine, are in research preview. The preview covers macOS and Linux on the Pro, Max, and Ultra plans.

2. **Turn on the prerequisite.** The setting “Let your phone and claude.ai start sessions here” has to be on before the local tools setting, which depends on it.

3. **Turn on the local tools setting.** In the desktop app, switch on “Let cloud sessions run commands here in auto mode”.

4. **Confirm.** Turning the setting on includes a confirmation, so confirm the change to finish.

5. **Leave the app open.** Cloud sessions can use your files and run commands only while the Claude desktop app is open and connected on that computer.

**What auto mode means.** The setting in step 3 names auto mode, in which cloud sessions run commands on your computer without asking you each time. Anthropic attaches a warning to this behavior: "Auto mode reduces permission prompts but doesn't guarantee safety."